A nursing student has finished the Claude Academy course "AI Fluency: Framework and Foundations" and sits in front of Claude, unsure what to ask. The course suggests four directions for a conversation about its 4D competencies (Delegation, Description, Discernment, and Diligence). He can discuss how they apply to his degree program or job. He can explore how the AI Fluency Framework might evolve as AI capabilities advance and what new competencies might become important. He can ask, "Help me identify which of the 4D competencies I seem to understand well and which I might need to develop further, based on our conversation." Or he can share an exercise he did during the course and analyze it with Claude to improve his competencies. The exercise also has him upload the framework from https://ringling.libguides.com/ai/framework.